Reviewing a junior colleague's pull request for a Windows meeting client, a team lead notices that the caption handlers use whatever Zoom hands them without checking that anything is there. She wants a pattern to point to.

The Windows Meeting SDK captions example in the Zoom plugin, part of anthropics/knowledge-work-plugins, null-checks the SDK pointers that it uses. Both transcription handlers return early when the message object `messageInfo` is null. The manual caption text `ccMsg`, the message content, and the language objects `spokenLanguage` and `transcriptLanguage` are each tested before use, so no null pointer gets dereferenced or turned into a string. These lines come from different handlers, with some bodies shortened:

```cpp
if (!messageInfo) return;

const zchar_t* content = messageInfo->GetMessageContent();
if (content) {
    std::wstring wstr(content);
}

if (ccMsg) {
    std::wstring wstr(ccMsg);
}

if (transcriptLanguage) {
    std::wcout << L"  Target: " << transcriptLanguage->GetLanguageName() << std::endl;
}
```